**The MCP Inspector web client's backend and proxies**

The backend of the MCP Inspector web client follows the same proxy rules as the MCP Inspector CLI when it connects to remote HTTP/SSE servers. `HTTPS_PROXY` and `HTTP_PROXY`, in uppercase or lowercase form, select the proxy, while `NO_PROXY` exempts hosts. These are the conventional proxy environment variables, so the backend needs no Inspector-specific flag to use a proxy.